Claude Academy's "Introduction to Evals" has four main lessons, and each follows the same order. A short video comes first. The lesson then shows how Meridian, a fictional engineering consultancy, built and ran an eval for one prompt. In this course, an eval is a test on your own cases that gives you a number to decide from, and Meridian's work is the example of building and running one.